**Has anyone at Anthropic written about using Claude for the company's own finance work?**

Yes. On May 22, 2026, Anthropic published "How Anthropic's finance team uses Claude to shape the narrative behind the numbers," written by Alice Fong, who works on its corporate finance and strategy team. Fong describes using Claude to maintain a single coherent financial narrative for the CFO and the board, and to free up 10 to 20 hours a week for higher-impact work. The article is a first-person account, filed under the product Claude Cowork, and it covers her board deck, monthly review and financial model work.